A real estate analytics product lets agents upload listing spreadsheets for Claude to chart. The developer has been treating the sandbox as a permanent workspace, leaving intermediate files there and planning to return to them next quarter.

That plan does not fit how the Claude API's code execution tool keeps data. The tool lets Claude run Bash commands and manipulate files inside server-side sandbox containers, and data in those containers is kept for at most 30 days. The limit covers execution artifacts, uploaded files and outputs. It applies to everything processed within the container environment, so the spreadsheets and intermediate files there fall under it.

For results needed next quarter, the developer should rely on the Files API, where files created by code execution stay until deleted. They can be fetched with `GET /v1/files/{file_id}/content` and saved in the product's own storage.